Money for the closing re-run is set aside early, at the point where a plan to speed up a Claude API workload gets its price. By then the plan has been agreed, the current setup has been run as the baseline, and five decision rules have been written down. No candidate change has been compared yet. These steps form the first two stages of the measured search, the method for weighing many latency changes on an eval.